A developer who has a need but does not yet know which Claude Platform feature serves it can consult a list that states each feature's purpose. That same list answers the follow-up question of where a given feature is available. It is published at `https://platform.claude.com/docs/en/build-with-claude/overview.md` as the Features Overview page.